**Which Copilot Money connector tools cover accounts, income, goals and net worth?**

Six of the tools that the Copilot Money connector gives Claude fall into this group. Three concern accounts: `get-accounts`, `get-account-balance-history`, and `get-account-performance`. Income is covered by `get-monthly-income`, goals by `get-goals`, and net worth by `get-networth-history`. All of them carry the `get-` prefix, in keeping with the connector being currently read-only, meaning it can view Copilot Money data without changing transactions, categories, or budgets.